**Why one connection can be proxied differently from another**

Proxy handling can differ within a single installation of Claude Desktop on 3P, because most traffic comes from three separate parts with differing ways of resolving the proxy. A `pip`, `npm` or `curl` command run during a task executes in an isolated environment called the sandboxed shell. Every session in the Claude tab or the Code tab is driven by the Claude Code engine, known as the agent. The Claude Desktop window, which runs that engine, is called the app.